`slack_channel_set_up_settings_refused` names the rejected setting in its message, which has the form `settings.{setting}: {reason}`. An example:

```text
settings.model: must be a model the organization is offered
```

The Claude Tag API (beta, Claude Enterprise organizations only) returns this code with status `400` when it refuses a setting while setting up a new Slack channel. The channel remains set up, with nothing stored. Correct the setting first, and then either change the channel's settings or send the setup request again.